Getting at the settings in a Claude Code plugin's `.local.md` file from bash means isolating the YAML frontmatter, the block enclosed by `---` lines. This one-line command outputs the lines inside that block and leaves out the `---` markers themselves:

```bash
sed -n '/^---$/,/^---$/{ /^---$/d; p; }' ".claude/my-plugin.local.md"
```

It is the extraction step in the hook example that the plugin-dev toolkit's plugin-settings skill supplies, where the result is assigned to a variable called `FRONTMATTER`.